**Q: I just want a simple PDF from scratch, a couple of lines of text and a rule under them. How does Anthropic's PDF skill do that?**

For basic creation, the `pdf` skill in the anthropics/skills repository uses reportlab's canvas, an object you draw on at given coordinates. `canvas` comes from `reportlab.pdfgen` and the `letter` page size from `reportlab.lib.pagesizes`. `drawString(x, y, text)` places text, `line(x1, y1, x2, y2)` draws a line, and `save()` writes the file. The example positions content with expressions such as `height - 100`.

```python
from reportlab.lib.pagesizes import letter
from reportlab.pdfgen import canvas

c = canvas.Canvas("hello.pdf", pagesize=letter)
width, height = letter

c.drawString(100, height - 100, "Hello World!")
c.drawString(100, height - 120, "This is a PDF created with reportlab")
c.line(100, height - 140, 400, height - 140)
c.save()
```